Before switching on daily reviews of her agents, the lead developer of a property-management app wants to sketch for teammates what moves where. The agents run on a self-hosted Claude Managed Agents server, and the review feature is risk detection.

A risk detection check involves three participants: the team, the server, and Claude. It covers each new or changed session in four steps:

1. The server sends the session and the agent's setup to Claude.
2. Claude sends findings back to the server.
3. If automatic pause is turned on, the server pauses agents that have several high-risk sessions.
4. The server gives the team the results and alerts.

Claude produces the findings, and the server does the pausing and the reporting. Step 3 happens only when automatic pause is on.